Mei's greenhouse dashboard is an MCP App. She wants Claude to edit the watering schedule only after a plant bed is selected, so her script adds that action after it has connected. The MCP Apps SDK throws `Client does not support tool capability`.

The action is an app tool, which lets Claude change what a view (one rendered instance of the app's UI) shows. The error appears because her `App` declared no `tools` capability. One fix is to call `app.registerTool` before `connect()`, so that the view declares the capability when it connects. The other is to pass the capability as the constructor's second argument, which suits Mei's late registration:

```ts
import { App } from "@modelcontextprotocol/ext-apps";

const app = new App(
  { name: "Greenhouse", version: "1.0.0" },
  { tools: { listChanged: true } }
);
```

`app.registerTool` requires `@modelcontextprotocol/ext-apps` 1.7.0 or later.